One block holds everything in the Haiku coding prompt for the Claude API's advisor tool (beta). It covers when the executor, such as Claude Haiku 4.5, should call the stronger advisor model and how it should treat the advice. It also instructs a consult on design, architecture, and risk questions where no file is touched, and sets a Hard rule demanding a consult before the first write, edit, or state-changing bash call. It suits predominantly coding or write-task workloads and costs accuracy on retrieval work.